**Q: Claude Code crashed with "oh no: Bun has crashed. This indicates a bug in Bun, not your code." and then `Bus error`. So it's a Bun bug, right?**

Not necessarily. Claude Code's runtime can print a crash report ahead of the shell's `Bus error` message, containing lines like these:

```text
panic(main thread): Bus error at address
oh no: Bun has crashed. This indicates a bug in Bun, not your code.
```

If Claude Code's executable became unreadable during the session, for example because it was truncated or was deleted on network storage, the unreadable file caused the crash, and Bun isn't at fault despite the wording. The report can also be absent altogether, when the runtime couldn't read the code that prints it. Start a new session to continue.